Create a Message is the Claude API endpoint that returns the model's response to a message request. Its response includes a stop reason, which says why generation ended, and a usage object, which reports token counts. Among the figures in the usage object are cache token counts, relating to prompt caching, and thinking token counts, relating to the model's thinking.